Reviewing a colleague's chat feature for a language-learning site, Ingrid found long chains of type checks on responses, explicit casts everywhere, and empty parameter objects passed just to satisfy method calls. The page also sat blank until a full reply arrived. The Anthropic C# SDK has offered shorter routes since version 0.1.0 (2025-10-27). That release added streaming methods, which deliver a response in pieces, and basic paginated endpoint support for results split across pages. For unions, which are values that can be one of several types, it added switch and match helpers and implicit union casts. It added implicit conversions to enums too. It also allowed omitting the params object, but only when all of the parameters are optional, so Ingrid can drop the empty objects in those calls alone.